**Apps and sites that custom Claude for Android widgets can't use**

Custom Claude for Android widgets (beta on Pro, Max, and Ultra) can't use most finance, health, or fitness apps. That kind of information can still reach a widget through a connector the user adds, a website, an email, or typed or shared text. Also unavailable are Zapier, Square, Amazon Selling Partner, Claude Docs, Claude Data, the connector that starts Claude Code sessions, and sites that need a key. Google Sheets works. A widget can't use the user's location, so the user should tell Claude the city instead.